`memory_20250818`, the memory tool type on the Claude API, runs on the client side. Claude sends a `tool_use` block naming a file operation, such as creating or deleting a memory file, and your application performs it against storage you control. Claude never executes the operation itself. The developer therefore has to build the safeguards into the handler, meaning the code that carries out each request. Typical safeguards include validating every path so it stays inside `/memories`, capping file sizes, removing files left unread for a long time, and stripping sensitive data before a write.